**Q: New to this. My chat uses a message thread, and ten turns in I want to give Claude another tool. How do I add it?**

Open a new thread. With message threads, a beta feature of the Claude Messages API in which the server keeps the conversation between requests, `tools` and `system` are accepted only on the create request. A continue request that includes either one returns a 400.

Take the whole conversation from your own copy, attach the updated `tools` (or the revised `system`), and send it with `"thread": {"type": "create"}` and the `message-threads-2026-08-12` beta header. From there, continue using the new response's `id`. On some models, including Claude Opus 5.6, the change invalidates earlier `thinking` and `redacted_thinking` blocks, so leave those out of what you send.